Four spec sheets go into each request on a camera comparison site, and shoppers want to know which sheet a given figure came from. The developer's current method takes each supporting quote and searches all four sheets for it, which picks the wrong camera whenever two sheets share a sentence.

Claude API citations already identify the document. Every citation in a Messages API response includes `document_index`, where the first document is 0, and `document_title`. Both fields appear on all three location types: `char_location` for plain text, `page_location` for PDFs and `content_block_location` for custom content.

```json
{
  "type": "page_location",
  "cited_text": "Water is essential for life.",
  "document_index": 1,
  "document_title": "PDF Document",
  "start_page_number": 5,
  "end_page_number": 6
}
```

This citation points at the second document. The site can keep its sheets in an array in request order, look up `document_index` there, and print `document_title` as the label.